**Lazy parsing of partial tool input in TypeScript streams on AWS**

During streaming, the JSON input for a tool call can be partial, meaning that only some of it has arrived. Anthropic's TypeScript package for AWS started parsing that partial tool JSON input lazily on 2026-06-18. The release responsible for this streaming behavior was version 0.5.0 of the AWS SDK package in the `anthropic-sdk-typescript` repository, which came after 0.4.0 of 2026-06-05.